**Troubleshooting: precision is much lower than recall**

*Applies to:* the retrieval augmented generation (RAG) pipeline in the Claude Cookbook's RAG guide, which retrieves documentation chunks and supplies them to Claude as context.

*Symptom:* average precision trails average recall by a wide margin. The guide's own recorded run of the basic pipeline showed this pattern, with precision at 0.43 and recall at 0.66.

*What the two numbers mean:* precision is |Retrieved ∩ Correct| / |Retrieved|, the fraction of returned chunks that were relevant. When it is low, many irrelevant chunks are being retrieved, and when it is high, there are few false positives. Recall is |Retrieved ∩ Correct| / |Correct|, the fraction of all correct chunks that were returned, so it measures completeness.

*A likely contributor:* the system retrieves a minimum of 3 chunks per query, which may affect precision scores and tilts the system toward recall. Take a question with only two correct chunks. If three chunks come back and both correct ones are among them, recall is a perfect 1.0, yet precision is 2/3, because the third chunk has to be counted as irrelevant.

*Whether to act:* precision and recall frequently trade off, and no single balance is right for every use case. In many RAG systems high recall takes priority, since LLMs can set aside less relevant text during generation. A modest precision score may therefore be an accepted cost of the design.

*What to check alongside it:* look at recall before changing anything. Low recall means that important chunks are being missed, and recall is crucial for making sure that the LLM has access to all the information it needs to answer.